Noor is adding Claude to a homework-help site and wants to log an identifier and token counts for every answer. She planned to estimate the counts from text length.

The Claude Messages API response already reports them. A request to `claude-opus-5-6` returns a JSON object like this one, with the text shortened:

```json
{
  "model": "claude-opus-5-6",
  "id": "msg_013mHbppMPd2PrVJzGMZPt2D",
  "type": "message",
  "role": "assistant",
  "content": [{"type": "text", "text": "..."}],
  "stop_reason": "end_turn",
  "stop_sequence": null,
  "stop_details": null,
  "usage": {"input_tokens": 21, "output_tokens": 305}
}
```

For her log, `id` identifies the message, and `usage` holds `input_tokens` and `output_tokens`. The `model` field names the model, `type` is `"message"`, `role` is `"assistant"`, and `content` carries the reply. In this example `stop_reason` is `"end_turn"`, while `stop_sequence` and `stop_details` are both `null`.